**Q: Two things about Claude Code's prompts: can a mod add an explanation when a tool asks for permission, and can I get rid of those "Try …" suggestions in the empty input?**

Claude Code 2.1.333 (November 30, 2026) covered both, using render sites, which are named places where a mod can draw.

The `Ask` render site lets a mod explain a tool's permission prompt by drawing above it. The `Placeholder` render site lets a mod set the dim example line shown in the empty prompt.

Turning the "Try …" examples off does not require writing a mod. Open `/plugin` and use the "Example prompts" switch, which was added in the same release.